Trailing padding has no place in the hash that an app submits to the Claude Platform OAuth (beta) PAR (pushed authorization request) endpoint. The app takes a `code_verifier` between 43 and 128 characters long and applies this formula, leaving the padding off:

```text
BASE64URL(SHA256(code_verifier))
```

The result is `code_challenge`, declared with `code_challenge_method=S256`. The request also needs a random, single-use value of up to 2,048 characters that the app compares when the callback arrives, and that value is `state`.